Request sizes in a songwriting app are normally tiny, yet for one user they jumped to the whole lyric history and stayed there for several turns. The app uses the SDK thread helper for message threads (beta header `message-threads-2026-08-12`), which store conversations on the server, together with `fallbacks` on the Claude API.

After a fallback model answers, the helper sends the full conversation in a new create request with `model`, `fallbacks`, and other parameters unchanged. The API stores that new thread only if the requested model answers. If a fallback model answers again, nothing is stored and the next turn needs another full create request.

Sticky routing can prolong this: after a create request falls back, later create requests with `fallbacks` for that conversation might go straight to the fallback model for about an hour, so every turn might carry the full history.